**Q: Can I give a Claude Files API upload a ten-minute lifetime and then extend it if the user keeps chatting? C# SDK.**

Neither half of that plan is supported. The lifetime is set with `ExpiresInSeconds` on `FileUploadParams`, which takes a whole number of seconds from 3,600 (1 hour) to 7,776,000 (90 days). Ten minutes is 600 seconds, below the minimum.

Extending is out as well. The countdown runs from the moment of upload, and the expiry can't be changed later. Choose a value at upload time that covers the longest session you expect, for example `ExpiresInSeconds = 604800` for seven days, because a message that references an expired file fails. Expiry also isn't a guaranteed-deletion control. Use `client.Files` with no beta header on Anthropic's C# SDK 12.41.0 or later.